Priya is a freelance data analyst who belongs to two Claude organizations, one for a retail client and one for a nonprofit. She needs to ask the nonprofit about a feature it manages, but her account page shows an email address at the retailer.

The address she sees is an internal help contact, the person or team inside an organization whom members contact about access, seats, and features that organization manages. It is available on Claude Team and Enterprise plans. Members of more than one organization see the contact for the organization they're currently using, and Priya is working in the retailer's. When she uses the nonprofit's organization and opens Settings > Account, she sees its contact under "Your organization's help contact," or its Primary Owner's name and email if the nonprofit hasn't set one.